Dana, who manages a dental office, hesitates to let an assistant touch her inbox because she fears a message going out before she has seen it. With Claude's Google Workspace connectors, the default answers that worry. Outside Auto mode, every action Claude takes on her behalf needs her explicit approval. If she asks Claude to forward a supplier's quote in Gmail, it asks first, and it does the same before sending or replying to an email and before sharing, moving, or trashing a file in Google Drive. Should her colleagues later want routine actions to go through without a prompt each time, the decision on Team and Enterprise plans belongs to the organization's owners, who choose whether members can allow these actions to run without asking.